# Worked example: two destinations, one workspace, on Google Cloud (Anthropic managed)

A team uses Claude through Google Cloud (Anthropic managed) and has two telemetry destinations, which are the places its workspace spans are sent. Destination A has a workspace list under `include`. Destination B has a workspace list under `exclude`. The team wants the spans of its staging workspace to reach A and no longer reach B.

Both goals are met with the same endpoint, Add a Telemetry Destination Workspace. It is a POST to `/v1/organizations/telemetry_destinations/{destination_id}/workspaces/{workspace_id}` and places one workspace on one destination's list, so two calls are needed. On Google Cloud that path follows a prefix containing the project, and an access token printed by gcloud authorizes the request:

```bash
curl https://claude.googleapis.com/v1/projects/$ANTHROPIC_GOOGLE_CLOUD_PROJECT/locations/global/claudeOrganization/invoke/v1/organizations/telemetry_destinations/$DESTINATION_ID/workspaces/$WORKSPACE_ID \
    -X POST \
    -H 'Content-Length: 0' \
    -H 'anthropic-version: 2026-10-21' \
    -H "Authorization: Bearer $(gcloud auth application-default print-access-token)"
```

**First call.** `DESTINATION_ID` is set to the ID of A and `WORKSPACE_ID` to the ID of the staging workspace. Because A's list works under `include`, staging spans start going to A.

**Second call.** `DESTINATION_ID` changes to the ID of B while `WORKSPACE_ID` stays the same. B's list works under `exclude`, so staging spans stop going to B.

**A repeated call.** A colleague later runs the first call again by mistake. The staging workspace is already on A's list, so nothing is modified and the API returns the existing entry.